"Which request does this answer belong to?" The developer of a city bus app hits that question when returning arrival times to Claude, and she starts sketching a counter to number her replies.

No counter is needed, because the Claude API supplies the identifier. When Claude calls a tool, the response contains a `tool_use` content block with three pieces: the tool's name, a unique `id` and the structured `input`. Her code runs the tool itself, then sends back a `tool_result` block whose `tool_use_id` is a copy of that `id`. In the Python SDK, with `run_tool` as her own function that dispatches to the arrivals lookup:

```python
for block in response.content:
    if block.type == "tool_use":
        result = run_tool(block.name, block.input)
        tool_results.append({
            "type": "tool_result",
            "tool_use_id": block.id,
            "content": json.dumps(result),
        })
```

Each result carries the `id` of the particular call it answers.